An orchestra's box-office team has one administrator with rights in Claude's organization settings and one engineer with shell access. After a key leak, each assumes the other goes first.

In the compromise response for a Claude Enterprise MCP tunnel, they start together. The Owner or Primary Owner begins by archiving the tunnel and does every step that names the Owner. The engineer who runs the tunnel stack (the software in the organization's clusters or hosts) begins by saving the logs, does the remaining steps, and runs the commands in each cluster and host.

One limit binds the engineer: after saving the logs, work continues only for an archived tunnel, apart from the check of each tunnel. If the tunnel's page shows a **Beta** badge or **Beta token**, or lacks **Connect tokens**, the research preview tunnel response comes first.